`self-hosted-2026-12-01` is the beta to strip from clients when a self-hosted Claude Managed Agents rollback targets release 0.17.0 or earlier, because those releases can refuse it. Timing is part of the step: remove the beta from your clients while the clients are stopped, as part of returning to the release that ran before the upgrade.